**Do I need to flip an org-level switch for admin permissions too?**

*I know features in Claude Enterprise must be enabled for the organization before a custom role can grant them. Same deal for something like billing access?*

No. The precedence chain on Claude Enterprise plans, in which the most restrictive of the platform, organization, role, and user levels wins, applies to capabilities such as chat or web search. Admin permissions, which open administrative areas like billing, identity, or privacy, work differently: neither an organization-level toggle nor a member's own settings gate them. When a member's custom role grants an admin permission, the member has that access. Custom roles still apply only to members whose role is set to "Custom."